The `down` line belongs to the `lockout` key of `pulse_model.json`, a file written by `pulse_compute.py`, the compute engine of the morning-plant-pulse skill in Anthropic's Claude for Manufacturing plugin. The lockout list itself picks out machines by words in plant records, such as *seized*, *jam* or *stuck*. The `down` line adds every other machine that is down, whatever its records say. It exists because the wording in stop, maintenance and diagnosis records varies too much to be relied on.